Status `409` on a Claude Tag API change, when no error code accompanies it, means something else changed or removed the resource while your request was running. Read the resource again, and resend the change only if you still need it. This status doesn't cover a change that completes between your read and your write; that sequence produces no `409`. If the response does carry a code, look it up in the list of error codes. The API is a beta for Claude Enterprise organizations.